Pulling linked customers' usage into your own system, for instance to feed an internal report, is possible from a back end in the Claude Platform OAuth beta. People can look at usage on the User profiles page of the Claude Console, but code that reads it has its own prerequisite. For that job, linked billing calls for an Admin API credential, so obtain one before you build the usage reader.